**From an AWS session to the Claude Console by JWT redirect**

A JWT issued by the AWS Console carries a Claude Platform on AWS user over to Anthropic's web interface. It is issued once the user, having assumed a role with the `aws-external-anthropic:AssumeConsole` permission, goes to the Claude Platform on AWS page, selects **Admin** or **Developer**, and clicks **Sign in**. This federation through AWS IAM ends with a redirect to the standard Claude Console at `platform.claude.com`.